Halfway through an afternoon, a customer support agent that Daniel operates stopped answering in an open conversation, and attempts to start fresh conversations failed as well. He had changed nothing. An administrator had just shortened the list of geographies the workspace permits for model processing.

This is intended behavior in Claude Managed Agents (beta header `managed-agents-2026-04-01`). Daniel's agent carries an `inference_geo` pin, which fixes where its model requests run, and pins are enforced strictly rather than grandfathered. When an admin narrows `allowed_inference_geos` so that an agent's geography is no longer on the list, new sessions from that agent are rejected, and a session already running refuses its next turn. Workspaces rely on this strictness for residency, so it applies even to a policy change made mid-session. Daniel should compare the agent's `model.inference_geo` with the workspace's current allowed list.